**Error statuses and gaps after a closed pane**

Every Friday afternoon, a site reliability engineer sees a cluster of failed-looking traces from Word users, and some sessions simply stop mid-task. People, it turns out, are closing the side panel while Claude is still working.

Claude for M365 handles this in a defined way when it reports to an organization's custom OpenTelemetry collector (Claude Enterprise or direct-provider deployments). If the task pane closes or reloads before a turn ends, the add-in ends the turn's open spans with an error status and sends them, the prompt's span first. Delivery is best effort:

* Some Office apps close the pane without notifying the add-in, and nothing is sent then.
* Browsers cap requests sent at closing to 64 KB in total.
* The `agent.subagent_stream` span of a model call that a tool makes and the `file.upload` span of an upload in progress are not ended, so they are not sent.